**Q: I'd like to get model information from the API in code. Can the Anthropic Python SDK list models, or look up one model by its ID?**

It can do both, through the Models resource at `client.models`.

```python
page = client.models.list(**params)       # GET /v1/models
info = client.models.retrieve(model_id)   # GET /v1/models/{model_id}
```

For a listing, `client.models.list(**params)` calls GET `/v1/models` and returns `SyncPage[ModelInfo]`, a page of `ModelInfo` objects. When you already have an identifier, pass it to `client.models.retrieve(model_id)`, which calls GET `/v1/models/{model_id}` and returns a single `ModelInfo`. The item type is the same in both cases, so code that works on a `ModelInfo` can serve either call.